**Annotated terminal session: finding the Service CIDR behind an IP validation failure**

An operator runs an MCP tunnel (Claude Platform, research preview) on managed Kubernetes. The tunnel's proxy, which forwards requests to upstream MCP servers, rejects an in-cluster server during IP validation. Addresses in this session are illustrative.

```bash
$ kubectl get svc kubernetes -n default -o jsonpath='{.spec.clusterIP}'
198.18.0.1
```

**Reading the output.** The command prints the cluster IP of the `kubernetes` Service in the `default` namespace. `198.18.0.1` is not within the RFC1918 private ranges that the proxy dials by default. Some managed distributions allocate the Service CIDR outside RFC1918, and this cluster is one of them.

**Finding the range.** A single address does not reveal the size of the block, so the operator looks up the cluster's Service CIDR and finds `198.18.0.0/16`.

**Deciding what to write.** The address is legitimate, so it can be admitted through `upstream.allowed_ips` in `config/mcp-proxy.yaml`, using the narrowest CIDR that covers it. A second upstream server runs outside the cluster at `192.168.4.10`. Setting `allowed_ips` replaces the RFC1918 default, which means its private range has to be listed alongside the new block:

```yaml
upstream:
  allowed_ips:
    - 198.18.0.0/16
    - 192.168.0.0/16
```

**Two things the operator ruled out.** Moving the upstream server to an IPv6 address would not avoid the check, since IPv4 is the only version supported between proxy and upstream. Copying in the egress range from the tunnel's network requirements would not help either, because that range concerns cloudflared's connection to the tunnel edge, a separate hop.